**People keep telling me to write an "eval" for the skill I made for Claude. What is that?**

An eval is a reusable way to tell whether your skill did a good job. As Claude Academy's AI Fluency for Scientists (beta) course teaches it, an eval has two parts. It names the attributes of a good output, and for each attribute it says what passing looks like. For example, an eval for an AI that flags errors in clinical trial documents might name the attribute "Is the error real?" and define passing as the document's own text proving the error. Because the criteria are written down, you can apply the same check to each result your skill produces.